**`tccutil reset Microphone <bundle-id>`: the three-step fix**

`tccutil reset Microphone <bundle-id>` resets the macOS microphone permission of one app, named by its bundle identifier. It is the first of three steps for Claude Code voice dictation when your terminal isn't listed in the macOS Microphone settings:

1. Run the command with your terminal's identifier. For the built-in Terminal:

```
tccutil reset Microphone com.apple.Terminal
```

2. Quit the terminal with Cmd+Q and open it again.
3. Start Claude Code, run `/voice`, and allow microphone access when macOS prompts.

Include the identifier, because the command without one revokes microphone access from every app on the Mac.